**How long do files stay in Claude's Files API, and what really happens when I delete one? Can I undo it?**

A file stays until one of two things happens: you delete it with `DELETE /v1/files/{file_id}`, or it reaches its `expires_at` timestamp, if you set an expiration at upload.

Deletion has no undo, and deleted files cannot be recovered. The file becomes inaccessible through the API shortly after you delete it, although it may persist in Messages API calls that are still active and in their associated tool uses. Files that users delete are deleted in accordance with Anthropic's data retention policy. In the Python SDK, the call is:

```python
client.files.delete(file_id)
```